The `search-strategy` skill of the enterprise-search plugin, found in the GitHub repository anthropics/knowledge-work-plugins, shows what a clarifying question looks like with a made-up example:

```
Ambiguous: "search for the migration"
→ "I found references to a few migrations. Are you looking for:
   1. The database migration (Project Phoenix)
   2. The cloud migration (AWS → GCP)
   3. The email migration (Exchange → O365)"
```

The reply first reports that several migrations turned up, then offers them as numbered options so the user can pick one.